Confirming that a new agent really runs on US inference needs no second request in the Claude Managed Agents beta, because the create response returns the pin inside the agent's model object. In the Python SDK, that value appears as `agent.model.inference_geo`. The pin is requested through `inference_geo`, which takes `"us"` or `"global"`. Models without support for the field answer with a 400 error.

```python
agent = client.beta.agents.create(
    name="Geo-pinned assistant",
    model={"id": "claude-opus-5-6", "inference_geo": "us"},
    system="You are a helpful assistant.",
)
pin = agent.model.inference_geo
```